**Q: Did Anthropic ever bulk-edit the temperature on prompts saved in the Claude Console? Someone here claims everything got bumped to 1.**

Not in the change they are probably thinking of. On February 24, 2025, Anthropic raised the Console's default temperature from 0 to 1, but only for new prompts. Existing saved prompts were left unchanged, so anything your team had saved before then kept the temperature it already had.

The reason given was consistency: the Claude API's default temperature was 1, and the Console default was brought in line with it. If prompts created after that date show 1 and older ones show 0, this change explains the split.